**Do I need a separate test app before trying Linked billing?**

*I'm about to register our product as an OAuth app for Linked billing on Claude Platform. I assume I have to build a sandbox app first. Right?*

No, it's optional. Linked billing, the Claude API beta in which customers pay for Claude usage in your product through their own Claude organization, puts every new app in testing. That means you can try linking with your production app and its test users straight away.

If you prefer isolation, register a second app for testing. Nothing carries over between the two: each app has its own connections, test users, status, and operator service account (the non-human account that your back end uses to bill linked customers).